A freelance product consultant works from a paper notebook and has linked no tracker, chat app or wiki to Claude. She still owes her client a status report and wonders whether she can get help drafting it. The stakeholder-update skill in Anthropic's Product Management plugin covers this case. Its third step normally pulls context from a connected project tracker, chat tool, meeting transcription tool or knowledge base. When no tools are connected, the skill tells Claude to ask the user for four things:

- what was accomplished since the last update
- current blockers or risks
- key decisions made or needed
- what is coming next

She can run `/stakeholder-update`, answer those four points from her notebook, and the workflow continues to generating the update for her chosen audience.